**How does my WorktreeRemove hook know which directory to clean, and can it print a message back through JSON?**

Claude Code sends the common input fields plus `worktree_path`, the absolute path of the worktree being removed. A command hook reads it from stdin:

```json
{
  "session_id": "abc123",
  "transcript_path": "/Users/.../.claude/projects/.../00893aaf-19fa-41d2-8238-13269b9b3ca0.jsonl",
  "cwd": "/Users/...",
  "hook_event_name": "WorktreeRemove",
  "worktree_path": "/Users/.../my-project/.claude/worktrees/feature-auth"
}
```

Returning JSON won't get a message through. For `WorktreeRemove`, Claude Code throws away the hook's JSON output fields, `systemMessage` and `continue` among them, so setting those has no effect.